After a week of trying different response modes in Claude Code, Kwame, a mobile developer, wants the behavior he had on the first day and isn't sure whether "nothing selected" is something he can choose.

It is. Claude Code starts in the Default output style. An output style is a set of instructions for Claude's role, tone, and response format, and Default means none is selected: Claude Code adds no style instructions, and Claude works from Claude Code's standard system prompt, which is written for software engineering tasks.

`default` appears in the `/output-style` list with the other styles and is selected the same way. On Claude Code v2.1.269 or later, Kwame can run the command with no argument to list the styles and see the current one marked, then switch back:

```text
/output-style
/output-style default
```